**How do I keep `allowManagedPermissionRulesOnly` on without breaking file saves in Cowork?**

Add allow rules for the folders your users connect in Cowork, the Claude Desktop app feature whose sessions run on Claude Code. The rules belong in the managed source Claude Code selects on those machines. On an MDM-managed fleet, that is the MDM policy, not a separate managed settings file. This `managed-settings.json` shows the keys, which an MDM policy also takes:

```json
{
  "allowManagedPermissionRulesOnly": true,
  "permissions": {
    "allow": [
      "Edit(~/CoworkProjects/**)"
    ]
  }
}
```

The rule allows edits under a `CoworkProjects` folder in each user's home directory, so swap in the folders people actually connect. Absolute paths use the `//` form. After you deploy the policy, Claude can save files under that folder in a new Cowork session.